Because a PENDING rollup rule in TRES Finance may be auto-approved after a delay, changing it in place can race with its activation. Claude is therefore instructed to favor creating new rules for aggregating sub-transactions, and to modify a pending one only on the user's explicit request. Such a modification is still supported: it is made by supplying a top-level `ruleId: <id>` that identifies the existing rule. The guidance belongs to the tres-rollup-rules skill, part of the TRES Finance plugin for Claude Code.